A freelance bookkeeper who also writes a little code wants a tool where she can type questions about a client's numbers and see the answers drawn as charts, and she would like a working starting point instead of an empty project. Anthropic's claude-quickstarts repository on GitHub contains one: the Claude Financial Data Analyst, kept in the folder `financial-data-analyst`.

It is a Next.js application that joins Claude's capabilities with interactive data visualization, so a user analyzes financial data by chatting. It suits her because of what a quickstart is meant to be. The repository is a collection of projects that help developers begin building applications on the Claude API, and each one provides a foundation to build upon and customize. She can take the financial data analyst project, supply her Claude API key, and adapt it to her clients' work.